A homework-help site routes a chat to a different Claude model partway through when the questions get simpler. Its dashboard alerts on any discarded reasoning, and the alert fires after many of these handoffs. The on-call engineer suspects a bug in how history is stored.

Two separate checks apply to preserved `thinking` blocks on the Claude API. The model check asks whether the current model reads blocks from the model that produced them; a block it cannot read is dropped. The prefix check asks whether the conversation before the block is unchanged.

Entries of `model_binding_mismatch` after a model switch come from the model check. They are expected and unbilled. Only `prefix_binding_mismatch` points to a problem in the application's own code. The engineer should filter the `input_transformations` entries, returned with the beta `thinking-binding-controls-2026-08-01`, and alert only on `prefix_binding_mismatch`.